**What is BAMAgent?**

BAMAgent is the internal platform that Balyasny Asset Management (BAM) built for securely deploying AI agents into approved enterprise workflows. It gives agents the tools and systems they need, and only those tools and systems. In an interview Anthropic published on September 17, 2026, Chief AI Officer Charlie Flanagan said the firm had been building BAMAgent for six months. At that point, he said, it supported thousands of autonomous agents working 24/7. Both the six-month figure and the agent count describe the platform as of that interview.